A platform engineer named Idris hands parts of a large cleanup to helper agents inside Claude Code. He sometimes says no when a helper asks to run a command he dislikes, and he wants the helper to look for another route, not abandon the job.

Those helpers are subagents, which Claude Code runs through the Task tool. The release notes for Claude Code 2.1.0 (January 7, 2026) reported an improvement for exactly this case: subagents continue working after a permission denial, which allows them to try alternative approaches. For Idris, refusing one command no longer had to end the subagent's work, because it could go on and attempt the goal a different way. He can run `claude --version` to confirm that his installation is 2.1.0 or later.